**Decision guide: which Dx Devextreme skill fits the question?**

DevExpress's Dx Devextreme plugin for Claude divides its DevExtreme help into separate skills. A useful way to place a question is to ask whether it concerns the project, the data or a particular component.

**Is DevExtreme not yet in the project?** The relevant skill is `devextreme-app-setup`. It works on both new and existing apps built with Angular, React, Vue, jQuery or ASP.NET Core (Razor). Four jobs fall to it: scaffolding a project, installing `devextreme` and its UI wrapper, choosing the version and loading a theme.

**Is the question about a data store?** Anything that involves DataSource, ArrayStore, LocalStore, ODataStore or CustomStore concerns the DevExtreme data layer. The skill `devextreme-datasource` helps developers configure that layer across Angular, React, Vue, jQuery and ASP.NET Core Controls.

**Is it about a button?** A developer who asks how to respond to a click, add an icon or configure a button is asking about dxButton, the DevExtreme Button component. The skill for it is `devextreme-button`.

**Is it about some other part of DevExtreme?** Check the subject against the plugin's full range. In addition to App Setup, DataSource and Button, Dx Devextreme provides skills for DataGrid, Scheduler, Form, Chat, SelectBox, DateBox, CheckBox, NumberBox, TextBox, TextArea and Theming. A question about a DateBox or a Scheduler, for example, is within that range.